**`AnthropicBedrock` and its names in other languages**

`AnthropicBedrock` is the SDK client for `bedrock-runtime` (Claude on Amazon Bedrock). It ships in the SDK package for Amazon Bedrock together with the `bedrock-mantle` client, and its latest version takes a user profile ID, for attributing a request to an end customer, just as that client does. Six languages name it differently:

| Language | Name |
|---|---|
| C# | `AnthropicBedrockClient` |
| Go | `bedrock.WithLoadDefaultConfig()` |
| Java | `BedrockBackend` |
| PHP | `Bedrock\Client` |
| Ruby | `Anthropic::BedrockClient` |
| Rust | `bedrock::Client` |

Some models need an earlier SDK version, so check before upgrading.